An engineering manager named Ingrid keeps receiving charts showing that onboarding completion fell, with no hint of what her team should investigate or roll back. A falling line alone gives her nothing to assign.

The fix, when Claude Cowork writes the metrics narrative, is to have Claude compare the change with what was released. Checking the changelog and Linear over the same time window turns a correlation into a causal hypothesis the team can act on. Once the prompt has asked Claude to isolate the driver of the move, it adds:

```
check it against what shipped in the same window
```

If the changelog is a flat file, such as `changelog-apr.md`, Ingrid puts it in the working folder that Claude reads from, next to the metrics export. The result is a hypothesis linking a ship to the move.